**Q: My team runs its databases on Cloud SQL for SQL Server. I heard the Claude marketplace has a plugin for that and that Anthropic has verified it. Is that right?**

Yes, that is correct. The plugin is named Cloud SQL SQL Server, and it is listed among the plugins in the Claude marketplace on claude.com. Its listing carries the "Anthropic verified" label. The listing gives the plugin's purpose in one line: "Connect to Cloud SQL for SQL Server". The plugin's name is written without the word "for", while the service that it connects to is called Cloud SQL for SQL Server. The page is at https://claude.com/marketplace/plugins/cloud-sql-sqlserver.